Every afternoon, freelance grant writer Omar hits the cap on the free Claude plan halfway through a draft. He has been arranging his day around the five-hour reset, doing errands while he waits, and deadlines are making that impractical.

The way to get more usage than the free Claude plan provides is to upgrade to a paid subscription. Anthropic offers several paid Claude subscriptions, and they come with additional usage as well as additional features. Omar can compare them on the Plans & Pricing page at claude.com/pricing and choose the one that matches his workload. On the free plan he remains subject to a session-based limit that resets every five hours and a message count that varies with demand, which is why his afternoons are hard to plan.